For a target of Claude Opus 4.8 or Claude Opus 4.7, `/claude-api migrate` (the model migration subcommand of the `claude-api` Agent Skill) does three model-specific things. It removes the `temperature`, `top_p` and `top_k` parameters, which is a breaking parameter change. It recommends `xhigh` as the `output_config.effort` starting point for coding and agentic use cases. When reasoning is shown to users, it opts back into thinking summarization by setting `thinking.display: "summarized"`.